The Zoom Apps SDK works only inside the Zoom client, according to the zoom-apps-sdk skill of the partner-built Zoom plugin in Anthropic's knowledge-work-plugins repository. When the app is opened in a regular browser, `window.zoomSdk` still exists, but `sdk.config()` throws an error. The skill's advice is always to put the call in try/catch with a fallback UI, and to add a 3-second timeout in case the SDK hangs.

```javascript
let sdk = window.zoomSdk;

async function init() {
  try {
    const configResponse = await sdk.config({
      capabilities: ['shareApp', 'getMeetingContext', 'getUserContext'],
      version: '0.16'
    });
  } catch (error) {
    console.error('Not running inside Zoom:', error.message);
    showDemoMode();
  }
}

function showDemoMode() {
  document.body.innerHTML = '<h1>Preview Mode</h1><p>Open this app inside Zoom to use.</p>';
}
```